**Requirements specification: checkpoint acceptance module**

These requirements define a module that decides whether to accept a checkpoint from the Access Transparency transparency log (beta, part of the Compliance API). A checkpoint is a signed note that commits to the log's contents.

1. *Split.* The module divides the note at the blank line. The signed body is all bytes ahead of that line, and the newline that ends the last body line is part of it.
2. *Body.* Line one is the origin, line two is the decimal tree size, and line three is the root hash in base64. Further lines are allowed. They stay in the signed bytes, and the module disregards any whose meaning it does not know.
3. *Signature lines.* Below the blank line, each signing key contributes one line: an em dash (U+2014), the origin, then a base64 value.
4. *Key selection.* The module decodes that value. Its leading 4 bytes select the verifier key with the same `key_hash`, and the remainder is the signature. Lines naming another origin, or carrying a key hash the module lacks, are passed over.
5. *Algorithms.* For `ecdsa_p256_sha256`, the module checks an ASN.1 DER ECDSA P-256 signature over the body's SHA-256. For `ml_dsa_65`, it checks an ML-DSA-65 (FIPS 204) signature over the body itself with an empty context string. Keys of unsupported algorithms are skipped.
6. *Provenance.* The signing key appears among the key fingerprints that Anthropic publishes outside the API. A valid signature by such a key shows that Anthropic's transparency log service produced the checkpoint.
7. *Ownership.* The signed origin line equals `axt.anthropic.com/<organization UUID>`, built from the UUID shown in the Claude Console. The module does not take the expected value from the `origin` field of `GET /keys`, which is informational.